**Q: For a longer-lived Claude prompt cache I figured I'd change `"ephemeral"` to something like a persistent type, and set the lifetime in seconds. Right?**

Neither change is how it works. In the Claude API, `type` stays `"ephemeral"` for both lifetimes. Duration is controlled by a separate, optional key named `ttl`, short for time-to-live, inside the same `cache_control` object. Omit it and you get the default of 5 minutes. Set it to the string `"1h"` and the lifetime extends to one hour.

```python
"cache_control": {"type": "ephemeral"}               # 5 minutes (default)
"cache_control": {"type": "ephemeral", "ttl": "1h"}  # 1 hour
```

With the Python SDK, either object can go on a content block, such as a text block in the `system` list passed to `client.messages.create`. Existing code that never mentions `ttl` is valid and runs on the 5-minute default.